Trend Analysis is a part of the review written under the metrics-review skill in Anthropic's Product Management plugin. For each metric worth discussing, it covers three things: what happened and how significant the change is, why it likely happened, and whether it is a one-time event or a sustained trend. The likely cause is attributed from known events, correlated metrics and segment analysis.